**My fix is sitting on a feature branch. Why don't our claude.ai members have it?**

Two things have to happen first. For a plugin your Team or Enterprise organization distributes through organization settings on claude.ai, organization sync (the process that reads your repository and delivers the plugin to members' accounts) looks at the repository's default branch. Work on another branch isn't what it reads, so merge the fix into the default branch. Members then receive the new version only after the marketplace, meaning the repository you added in organization settings, has synced. An Owner can trigger that with **Re-sync**, or a push to the default branch triggers it when **Sync automatically** is on.